**Keeping the status job after launch**

During a cleanup sprint, an engineer at an agricultural-advice platform finds a scheduled task that still retrieves the user profile of a farming cooperative onboarded months ago. The cooperative applied to Anthropic directly, was approved and is live, so the task looks obsolete.

It should stay. For a customer who applied directly for Enterprise Frontier Safeguards (EFS) on Claude Platform, the platform goes on checking the `storage`, `cmek` and `human_review_exemption` features after onboarding. EFS is used for the cooperative only while those three remain `active`. The task's call, `GET /v1/user_profiles/{id}`, is how the platform sees them, so it should raise an alert when any of them is no longer `active`.

If the platform needs to end EFS for the cooperative, it does so by moving the cooperative's traffic.